# Exercise: find four bugs in a TypeScript Managed Agents loop

The fragment below is meant to follow dynamic workflow runs in a Claude Managed Agents session (beta). `openRuns` holds the IDs of runs that have been created and have not ended, and it is maintained correctly in cases omitted here. `callTool` is the developer's function for running a custom tool.

```typescript
const stream = await client.beta.sessions.events.stream(session.id);
for await (const event of stream) {
  switch (event.type) {
    case "agent.custom_tool_use": {
      const result = await callTool(event.name, event.input);
      try {
        await client.beta.sessions.events.send(session.id, {
          events: [{
            type: "user.custom_tool_result",
            custom_tool_use_id: event.id,
            content: [{ type: "text", text: result }],
          }],
        });
      } catch (error) {
        console.log(error);
      }
      break;
    }
    case "session.status_idle":
      if (event.stop_reason.type === "end_turn") break;
  }
}
```

## Solutions

1. **No permission check.** Every call is executed. The case should begin with `if (event.evaluated_permission !== "allow") break;`. Calls marked `ask` are paused for confirmation and then wait indefinitely unless another branch answers them, and that branch must never allow every call.
2. **The catch swallows everything.** Only the 400 refusal, which the server can return once it has archived the call's thread, should be logged and skipped. Start the block with `if (!(error instanceof Anthropic.BadRequestError)) throw error;`.
3. **The done test ignores open runs.** An `end_turn` idle is not completion while a run is open. The condition needs both parts: `openRuns.size === 0 && event.stop_reason.type === "end_turn"`.
4. **The exit is wrong.** Inside `switch`, a plain `break` leaves the switch and the iteration carries on. Write the header as `loop: for await (const event of stream)` and exit with `break loop`. A `case "session.status_terminated": break loop;` is needed as well.